`/buyer-list`, a command in the Investment Banking plugin of Anthropic's GitHub repository anthropics/financial-services, accepts a company or a sector as its argument. The hint in the command file's frontmatter shows this:

```
argument-hint: "[company or sector]"
```

When the user supplies a company or sector, Claude is instructed to use it. When neither is given, the command directs Claude to ask the user for the target company details.